Two situations leave a web page without the Zoom Video SDK global: the `source.zoom.us` CDN is blocked by the network or by an ad blocker, or an ES module loads ahead of the SDK script. In either case, according to the partner-built Zoom plugin's web troubleshooting guide, the developer sees the error "ZoomVideo is not defined" or "WebVideoSDK is not defined".